After a planning workshop, an operations manager is left with a whiteboard of things that could go wrong for the business. Some are common, one is peculiar to her company, and several already have notes on how they are being reduced. She asks which Sprinto tools deal with this material.

The Sprinto plugin in the Claude marketplace, which helps authorized organization users manage risks among other things, lists four risk tools:

```
action__ADD_BULK_ORG_RISK_ITEMS
action__ADD_CUSTOM_ORG_RISK_ITEM
action__ADD_ORG_RISK_MITIGATING_NOTE
action__APPROVE_RISK_V2
```

Going by the names, the first concerns adding organization risk items in bulk, the second a custom risk item, the third a mitigating note, and the last approving a risk. The listing shows names only, and Anthropic states that it cannot verify that the developer's tools will work as intended.